`org:admin` is the OAuth scope that the access token must carry on every request to the Workload Identity Federation (WIF) endpoints of the Claude Admin API, which manage service accounts, federation issuers, and federation rules. Each request also needs the API version header. These endpoints do not accept an Admin API key in `x-api-key`, so examples for other Admin API endpoints that use that header do not carry over. Anthropic grants the `org:admin` scope only to users and service accounts with the admin role, and the scope gives access to the whole organization.